**The tunnel stack install as the unit of deployment (MCP tunnels, Claude Enterprise)**

An install of the tunnel stack is one copy of the software that serves an MCP tunnel in Claude Enterprise, deployed to a single cluster or host. A tunnel isn't limited to one install. The same tunnel can be served from several clusters, several hosts, or both, and each of those places has its own install. Clusters are added with the Helm chart, and hosts are added with Docker Compose.